Disabling a locally loaded dependency takes down the Claude Code plugin that needs it, as long as the dependency hasn't been installed from its marketplace. The dependent plugin is disabled the next time plugins load, and the error message closes with `is disabled — enable it or remove the dependency`. If the message calls the dependency by a name of the form `<name>@inline`, it is talking about the copy you loaded with the `--plugin-dir` flag.